**Q: My category names are long and overlap on the x-axis. Rotating them to vertical is the recommended fix in the Data Analyst plugin's chart guidance, yes?**

No. The typography guidance in the data-visualization skill of Anthropic's Data Analyst plugin (anthropics/knowledge-work-plugins) says axis labels should be readable and "Never rotated 90 degrees if avoidable". It tells you to shorten or wrap them instead. Two related principles cover the other text on a chart. Data labels, the values printed on the marks, add precision and belong on key points rather than on every single bar. Text annotations serve as highlights that call out specific points.